**Is Claude for commerce Messages API only? We haven't picked a runtime yet.**

No. Claude for commerce, the open-source blueprint for commerce agents, implements each of its two agents three times. The shopping agent for customers and the merchant agent for store operators both have a working version on the Messages API, another on the Claude Agent SDK, and a third on Claude Managed Agents. You can read the same design on each runtime before you commit to one.

When you're ready to move from the reference code to your own stack, the blueprint also ships a Claude Code plugin that scaffolds the same agent design against your systems. All of it is reference code to fork and adapt, not a hosted service or supported product.